**Escalating to a stronger model mid-answer**

*My plan: run a fast Claude model, detect when it's stuck, then fire my own second request at a more capable model. I assume that orchestration has to live in my code?*

It doesn't have to. The Claude API's advisor tool handles this pattern with two roles. The *executor* is the faster model that is producing the response. The *advisor* is a higher-intelligence model. With the tool, the executor can consult the advisor mid-generation, while it is still working on its output.

The advisor tool belongs to the server tools, the group that runs on Anthropic's infrastructure. Your application contains no handler code for the consultation.